Starting Claude Code deep inside a monorepo, such as in `packages/frontend/`, doesn't cost you the skills (`SKILL.md` instruction folders) stored at the top of the repository. Every `.claude/skills/` folder from your launch directory up through the repository root is loaded. If you later need the project skills of another directory, move the session there; from v2.1.246 onward Claude Code adds that directory's skills when you do so with `/cd`.